The director of a small arts fellowship fills each cohort through recommendations from trusted contacts and suspects that talented people outside that circle never get noticed. Brian Impact Foundation was in the same position before it selected Anthropic for foundation models. According to Anthropic's case study, it relied on members of its expert network to recommend candidates for its fellowships. The team knew it was potentially missing innovators who could benefit from the foundation's support, but it did not have the time or resources to broaden the search. The foundation later used Claude, through its BEES platform, to identify prospective candidates from data gathered on the open web.